**Q: I'm scripting Zoom Contact Center flow deployments: import, tweak, publish, and sometimes clean up. Publishing counts as an update rather than a write, I think?**

You have it right. The Zoom plugin's granular scopes reference in Anthropic's knowledge-work-plugins repository sorts the flow-changing endpoints into three OAuth scopes, two endpoints each:

| Scope | Endpoints |
|---|---|
| `contact_center:write:flow:admin` | Import a flow, add flow entry points |
| `contact_center:update:flow:admin` | Edit a flow, publish a flow |
| `contact_center:delete:flow:admin` | Delete a flow, remove flow entry points |

Your script needs write for the import, update for editing and publishing, and delete for removing flows or their entry points.